**`client.beta.environments.create`**

In the Anthropic Python SDK, `client.beta.environments.create` defines a Claude Managed Agents environment, a reusable container spec. Packages declared in its config come preinstalled in every session, so the agent can begin without running pip install.

```python
env = client.beta.environments.create(
    name="cookbook-data-analyst-env",
    config={
        "type": "cloud",
        "networking": {"type": "unrestricted"},
        "packages": {
            "type": "packages",
            "pip": ["pandas", "plotly"],
        },
    },
)
```

The `unrestricted` networking type shown here lets the agent reach anywhere on the internet. For production, replace it with a host allowlist.